Access to a personal GitHub account's repositories is one example of what a Claude Tag Bundle can hold without showing it in either of its repository lists. Suppose an admin reads a Bundle through the beta Claude Tag API, which only Claude Enterprise organizations can use, and finds nothing under write access and nothing under read-only access. The admin still can't conclude that the Bundle gives Claude no repository access in Slack. Two empty fields, `repositories` and `read_only_repositories`, are compatible with a Bundle that keeps such access.